`bun run http` starts the HTTP transport of the Managed Agents MCP server quickstart (`managed-agents/mcp-server-typescript` in Anthropic's claude-quickstarts) on the local machine:

```bash
bun run http   # http://127.0.0.1:3000/mcp
```

The server answers 421 to any `Host` header it was not told about. Testing through a tunnel such as ngrok or cloudflared therefore requires adding the tunnel's hostname to `ALLOWED_HOSTS`.